**Q: I have a big CSV and only need one total out of it. I assumed Claude has to read the whole thing in the prompt. Is that right?**

No. On the Claude API you can keep the file out of the context window entirely. Upload it through the Files API, then mount it into the code execution tool, which gives Claude a sandbox for running code. Claude runs pandas against the file there, and only the answer reaches context. This fits jobs such as computing one aggregate number, for example the total paid on collision claims in a 5,000-row payout ledger that would take more than 100K tokens if pasted inline. Keep in mind that code execution also bills sandbox container time beyond a free monthly allowance.